**I figured my employer can see everything I do on Claude Academy, since I use Claude at work. True?**

Not true. Your employer sees your Claude Academy data in three situations only. The first is that you enrolled in a course while signed in with your company's Claude organization. The second is that you imported your history from Skilljar, Anthropic's old course site, while signed in with that organization. The third is that you later moved a course into the organization.

Courses that count toward your personal Claude account aren't visible to any organization, including the one you work for.